A memory store in Claude Managed Agents (beta) is a collection of text documents, scoped to a workspace and optimized for Claude. Attaching one to a session mounts it as a directory inside that session's sandbox, and the agent reads and writes it using the file tools it already uses for the rest of the filesystem. Two setups differ: self-hosted sandboxes get a synced copy instead of a live mount, and on Amazon Bedrock the agent uses memory tools that the service runs.